Lucía builds an employee portal for a logistics firm. She wants the portal to show a person's Zoom Phone record and let it be edited, and she needs the right permission for each of those two actions.

These are the "Get a user's profile" and "Update a user's profile" endpoints. The Zoom plugin in Anthropic's knowledge-work-plugins repository maps both to granular OAuth scopes, the per-endpoint permission strings, in `skills/oauth/references/granular-scopes.md`. Reading and updating are separate scopes on the same `user` resource, and each comes in three forms: unsuffixed, `:admin` and `:master`.

Getting a Zoom Phone user's profile uses one of these:

```
phone:read:user
phone:read:user:admin
phone:read:user:master
```

Updating the profile uses one of these:

```
phone:update:user
phone:update:user:admin
phone:update:user:master
```

Since her portal does both, Lucía chooses one scope from each set.